An audiobook publisher's cost spreadsheet uses one flat rate for Claude Haiku 5.5. It matches the bill for short stories but underestimates it for full novels, which are sent whole in bulk overnight jobs to produce synopses.

The gap comes from how the Message Batches API, the asynchronous half-price way to send many Messages requests, prices this model. Claude Haiku 5.5 has two batch tiers based on prompt length, quoted per MTok (million tokens):

- Prompts up to 100,000 tokens: $0.05 input, $0.25 output.
- Prompts over 100,000 tokens: $0.25 input, $1.25 output.

The spreadsheet needs a prompt-length column so that long novels get the rate that is five times higher. Claude Haiku 4.5 has a single batch rate, $0.50 input and $2.50 output, which is above both Claude Haiku 5.5 tiers.